A developer's Claude API requests may carry a long list of examples or a large body of background material. They may repeat one set of instructions over many jobs, or extend a conversation across many turns. These workloads resend the same leading content, and they are the ones where prompt caching, which resumes from a cached prefix, helps especially.